# Pull request template for model upgrades made with the claude-api skill

Use this template when `/claude-api migrate`, the subcommand of the `claude-api` Agent Skill that moves code to a newer Claude model, produced the changes under review.

**Scope.** Paste the prompt you ran. It may cover a directory or specific files:

```text
/claude-api migrate apps/api.py and apps/worker.py to the latest Claude Opus model
```

If the prompt named only the target model, the skill asked before editing. Record whether you picked the entire working directory, a subdirectory or a list of files.

**Model IDs.** The skill classes each file as a caller, a model definer or an opaque string reference before it edits. Confirm that typed SDK constants changed too (for example `Model.CLAUDE_OPUS_4_8` to `Model.CLAUDE_OPUS_5_5`) and that platform formats survived, such as the `anthropic.` prefix on Amazon Bedrock. Changes for features unavailable on partner-operated platforms are skipped on purpose.

**Beta cleanup.** List the removed headers. The skill drops those the target model doesn't require, with `effort-2025-11-24`, `fine-grained-tool-streaming-2025-05-14` and `interleaved-thinking-2025-05-14` as examples, and switches `client.beta.messages.create()` back to `client.messages.create()`.

**Refusals.** Point to the new test for `stop_reason: "refusal"`, which comes before response content is read, and to any fallback code updated from earlier preview shapes. If the target is Claude Fable 5.2, 5.1 or 5, Claude Opus 5.6, 5.5 or 5, or Claude Sonnet 5.6 or 5.5, state which retry method was added: server-side fallback (typically `fallbacks: "default"`), the SDK middleware or a fallback credit.

**Manual verification.** The run ends with a checklist that the author must work through. Tick off what it typically contains:

- [ ] Integration tests
- [ ] Prompts that control length
- [ ] New cost baseline
- [ ] New rate limit baseline